Fleet managers at an e-bike sharing company start a battery analysis in the morning, leave for meetings, and resume hours later. The developer assumed the idle workspace would be gone, so the app reruns the whole analysis after any ten-minute gap.

The rerun is unnecessary. The app uses programmatic tool calling on the Claude API with `claude-opus-5-5`, so Claude's scripts run in a code execution container (tool version `code_execution_20260120` or later). After about 5 minutes of inactivity the container is checkpointed, and a later request that sends its ID restores it. In the Python SDK, pass the saved ID to `client.messages.create` as `container="container_xyz789"`.

Restoration works until the container expires, 30 days after its creation. Record the creation time yourself, because the response's `expires_at` value does not report that limit. A tool call still awaiting its result is a separate matter: it times out after about 4 minutes.